**I set `CLAUDE_CODE_DISABLE_SHIP` to `"1"` so that my custom `steward` command works in Claude Code. Am I done?**

There is one more check if your repository has a `.claude/skills/steward/SKILL.md` file. That variable, available in Claude Code v2.1.331 or later, turns off the built-in `/ship` and `/steward` after a restart. When your command is named `steward` and the repository also contains that file, check which of the two runs. Typing `/` at the Claude Code prompt and looking for your command's description or first line shows whether yours loaded. Don't remove the repository's file to settle the matter, because PR Steward and the watch (Claude's ongoing work on a pull request) read it as instructions.